**Q: Some of our mobile developers use the Simulator tool in Claude Desktop. I've been searching for a Simulator-specific signal in our OpenTelemetry data. Does one exist?**

It does. Simulator tool actions in Claude Desktop are recorded by the `host.mobile_simulator.action` event, which is part of Claude Code's OpenTelemetry event data. Its key attributes all use the `sdk_host.` prefix: `sdk_host.action`, `sdk_host.device_id`, `sdk_host.url`, and `sdk_host.success`. Write your detection rule or query against that event name and those four attributes. Claude Code emits the raw events only, so any alert on them has to be set up in your own observability backend.